**Invalid JSON output from a Claude Code hook**

Invalid JSON output, meaning JSON that can't be parsed or that fails schema validation, turns a Claude Code hook run on an event such as `PreToolUse` into a non-blocking error whenever the exit code is anything but 2, including 0. None of the fields are applied, and the action goes ahead unless the hook is one whose failure blocks the action. The `<hook name> hook failed` notice carries the parse or validation message, which points to what needs fixing in the output.